While moving an IT helpdesk bot to a beta Claude API feature, a C# developer gets stuck on the list of tools Claude may use. His earlier non-beta code wrapped each tool in `ToolUnion`, and he is unsure what the beta request expects.

For beta requests in the Anthropic C# SDK, tools go in the `Tools` property of `MessageCreateParams` as an array of `BetaToolUnion`, the beta type that holds tool definitions. The pattern looks like this:

```csharp
var response = await client.Beta.Messages.Create(new MessageCreateParams
{
    Model = "claude-opus-5-6",
    MaxTokens = 4096,
    Betas = ["<beta-flag>"],
    Messages = [ new BetaUserMessageParam { Content = "..." } ],
    Tools = new BetaToolUnion[] { new BetaSomeTool { ... } },
});
```

`BetaSomeTool` is a placeholder. He substitutes the specific beta tool type his feature calls for and fills in its fields. The file imports `Anthropic.Models.Beta.Messages` to match the `client.Beta.Messages` path.